**Planning capacity for a run alongside other traffic**

An organization that already sends heavy traffic to a model shares that capacity with any Claude Managed Agents workflow run (beta) whose threads use the same model. The run, an execution of an agent-written multi-agent program, draws on limits that the organization already has. There are two ways to prepare: keep headroom for the run, or ask for higher limits. The limits in question are the Messages API rate limits for each thread's model.